**Q: I've been looking at the AWS Amplify plugin for Claude, and my impression is that with Amplify Gen 3 it only pushes a front end live and leaves the database side to me. Have I got that right?**

That impression is too narrow. According to its listing on the Claude marketplace, the AWS Amplify plugin's Gen 3 coverage includes a managed Postgres backend with sign-in and row level security. The hosting side is broader than a single push as well: the listing names environments, Git and pull request deploys, custom domains, and logs. All of these items appear in the plugin's description of deploying and hosting websites and web apps on AWS with AWS Amplify Gen 3.